**Q: Some days Claude skips half my instructions, and other days it writes an essay when I wanted two lines. Are there any knobs I can turn?**

There are two, and both sit in Claude's model menu, next to the send button. The model setting determines the level of capability: you can switch up to a larger model like Opus or Fable, or down to a less capable one like Sonnet. The effort level signals how hard that model should work. These settings apply to both of your problems. They help when results fall short, as with missed instructions, unfinished work or low quality. They also help when you get more than you need, such as longer waits, longer answers or extra work you never requested.